To display results from live Zoom media, a backend built on Realtime Media Streams (RTMS) can pass its processed stream data onward using WebSocket, SSE or some other transport. The consumer at the far end may be a web dashboard or an app made with the Zoom App SDK. An RTMS system does not have to include this piece: the Zoom plugin's `zoom-rtms` skill in anthropics/knowledge-work-plugins calls it the "Optional frontend role".